**Q: Claude feature marked beta. OK for everyday use?**

Yes, with caveats. In Claude, the beta label means a feature is stable enough for regular use. It sits further along in development than a research preview feature, which is the earlier, more exploratory stage. Beta doesn't mean finished, though: Anthropic is still refining how the feature works, guided by what it learns from the people using it. Performance and reliability may vary compared with generally available features, the experience may change, and some beta features never graduate to a permanent place in Claude. Availability also differs by plan, so confirm in the feature's Claude Help Center article that your plan supports it.